Kofi runs a fiction-editing app written in Python. When a request is declined, his own wrapper catches the outcome and resends the prompt elsewhere. The wrapper has grown messy, and he calls Claude through two different API providers.

Fallbacks on refusal, supported in the Anthropic Python SDK since version 0.108.0 (2026-06-09), cover this job. That release added two forms. The first was support for server-side fallbacks on refusal, where the fallback is handled on the server. The second was a client-side fallbacks middleware, which runs inside the SDK client and was added for API providers that do not support server-side fallbacks.

Kofi upgrades to 0.108.0 or later and decides per provider. Where the provider supports server-side fallbacks, he uses those. Where it does not, he uses the client-side middleware in place of his wrapper.